**Two questions, two nested requests in connector sign-in**

"Who is this person?" and "May Claude access their account?" are answered by different servers when someone signs in with Claude from a connector, a beta feature. The identity question travels from the developer to `auth.claude.com`, and the person says yes on Claude's approval page; this is the developer's sign-in request. The access question travels from Claude to the developer's authorization server; this is Claude's request. The identity exchange is nested within the access exchange.